Musicians using a lyric-writing app stare at a spinner for a long stretch. Claude puts an entire song into one argument of a `save_lyrics` tool, and the app sees none of it until the last verse exists. The developer wants the first lines on screen early.

Fine-grained tool streaming, a stable feature of the Claude API, is built for latency-sensitive applications like this one. It passes a tool's input to the client while Claude is still generating it, with no server-side buffering and no JSON validation. Dropping the buffering step shortens the wait for the first fragment of a large parameter, whether that is a document, a block of code or a song.

The developer sets `eager_input_streaming` to `true` on `save_lyrics` and streams the request. Since nothing is validated, the input can be partial or invalid JSON, so the app guards its parse.